Beatriz, the sole developer at an architecture practice, wants to turn Claude on in one Slack channel from her terminal and ask it to be brief. The beta Claude Tag endpoint Set Up Slack Channel does both in one request:

```bash
curl https://api.anthropic.com/v1/organizations/claude_tag/slack_channels \
    -H 'Content-Type: application/json' \
    -H 'anthropic-version: 2026-10-21' \
    -H 'anthropic-beta: experimental-claude-tag-2026-10-21' \
    -H "Authorization: Bearer $ANTHROPIC_API_KEY" \
    -d '{
          "slack": {
            "channel_id": "C0456EFGH",
            "workspace_id": "T0123ABCD"
          },
          "settings": {
            "enabled": true,
            "instructions": "Keep replies short."
          }
        }'
```

She replaces the two values under `slack` with Slack's own identifiers: the channel's starts with `C` or `G`, and the workspace's starts with `T`. Her organization must own the workspace. The optional `settings` object here switches Claude on and stores the instruction. Before setup, Claude's Slack app confirms that the channel is in the workspace, is not archived and is visible to the app; a channel that fails this check returns 404.